On a train with patchy Wi-Fi, Jonas, a museum curator, opens an exhibition plan in Word. It worked with Claude yesterday, but the pane now reads "Can't check your organization's policy". He starts hunting for something wrong with the file.

The message is about his organization's list of blocked labels. His museum uses sensitivity label blocking, the Enterprise plan feature that stops Claude from reading content with chosen Microsoft Purview sensitivity labels. In Claude for Excel, PowerPoint, and Word, "Can't check your organization's policy" means that Claude could not load the list, and this device already knows that the organization blocks labels. Jonas should check his connection, then select "Try again".

A device without the list behaves differently. The first time the add-in opens on a device, for example, Claude may read content with a blocked label until the list loads.